A contract-drafting tool holds negotiations that stretch over days, and its developer plans to upgrade mid-week. The worry is that the model will lose what it had already worked out in open threads, and that a rollback might do the same.

The answer depends on direction. Thinking blocks are the parts of a response that carry the model's reasoning and get sent back on later turns. Claude Fable 5.2 reads the blocks that Claude Fable 5.1 produced, so a thread moving from `claude-fable-5-1` to `claude-fable-5-2` keeps its earlier reasoning. Threads whose `system`, `tools` or earlier messages were edited can get a 400 error, however.

Going backward loses reasoning, since Claude Fable 5.1 can't read Claude Fable 5.2's thinking blocks. On a rollback, the API drops those blocks and the request succeeds, with Claude Fable 5.1 working without that reasoning.